Around a hundred model calls is what one pass through nineteen tasks takes, and three of those tasks stand out for their expense. They are diagnostics tasks, costly because they get as far as a device log of 900 lines. These figures describe a live, token-spending run of the Tamberwick Home support-desk eval, the example shipped in the anthropics/single-agent-loop-kit repository.